`allowed_hostnames` and `allowed_push_refs` sit under `git` in the YAML settings file of self-hosted Claude Managed Agents:

```yaml
git:
  allowed_hostnames:
    - github.com
  allowed_push_refs:
    - refs/heads/agent/
```

Here the hostname list opens GitHub to agents for cloning. The push entry ends in `/`, so it covers each branch beneath `agent/`. A push to `agent/fix-tests` is permitted, and a push to `main` is not. Permission to push includes force pushing, which can erase a branch's history, and only the Git host can block that.